Get Claude Code Managed Settings Configuration is a beta organization endpoint of the Claude API. It retrieves two things about an organization's Claude Code managed settings: the managed settings mode and the RBAC Group order. The endpoint uses the GET method on the `configuration` resource, and its path contains no group identifier.

```
GET /v1/organizations/claude_code/managed_settings/configuration
```